**Does Google read my prompt when Claude shows a map?**

A coworker told me that whatever I type into Claude gets forwarded word for word to Google whenever a map or forecast appears. We're on Enterprise with maps enabled. Is she right?

**Answer:** She's mistaken about the prompt. For maps and weather content, which Google Maps powers, Claude does not send users' prompts to Google. It transforms the query into a generic search request, and that request is what Google sees. Some other information does reach Google, though: your IP address, plus your location data if you have consented. Google's privacy policy covers the data sent. This applies to Team plans as well as to Enterprise plans where an Owner or Primary Owner has enabled maps.